Every Friday, a project coordinator at a translation agency logs in to a client's vendor website and uploads finished files one form at a time. The agency's developer searched for an API to call and found that the site has none.

Software like this is what the browser and computer toolsets in Anthropic's Python and TypeScript SDKs are for. These beta toolsets let a developer build an agent that works inside a web browser or on a desktop, so it can use applications that offer no programmatic interface. The vendor site is a set of webpages, which makes the browser toolset the match: through the browser use tool, Claude navigates, reads and interacts with the pages. Had the client required an installed program, the computer toolset would apply. In either case the developer supplies a driver that operates the browser or desktop.